**Admin here. How do I block bypassPermissions mode in Claude Code for everyone? I assumed it was a top-level true/false flag.**

The key sits inside the `permissions` object, and its value is the string `"disable"`. Put it in your managed settings, the organization-deployed policy that Claude Code applies above user, project, local, and `--settings` values:

```json
{
  "permissions": {
    "disableBypassPermissionsMode": "disable"
  }
}
```

With `disableBypassPermissionsMode` set this way, `bypassPermissions` mode is turned off. If you deliver the policy as a `managed-settings.json` file, run `/status` in Claude Code in a terminal on one machine to confirm the file is listed as a setting source.